The `system` parameter of `client.messages.create` is where a system prompt goes in a Python call to the Claude API. A system prompt is text that guides how Claude responds, and it is defined as a plain string. The parameter sits alongside `model`, `messages` and `max_tokens` in the same call:

```python
client.messages.create(
    model=model,
    messages=messages,
    max_tokens=1000,
    system=system_prompt
)
```

Here `system_prompt` is a variable that holds the string.